Custom data retention controls are a feature of the Claude Enterprise plan that lets an organization manage how long Claude stores two kinds of data: conversations (chats) and projects. A user with the Primary Owner or Owner role sets a retention period of at least 30 days, and data that reaches the end of that period is permanently deleted. Without a custom period, Claude keeps this data indefinitely.